Enterprise Frontier Safeguards (EFS, in beta) on Claude Platform carries no charge from Anthropic. Costs come from the customer's cloud provider, which bills for storage, reads, writes, and key operations, plus any applicable network transfer. Anthropic reads and writes the customer's bucket from its own regions, and this can affect the network transfer costs.